**Flag to show token usage from the first second?**

*When I attach to Managed Agents sessions I always want the full detail. Can I skip toggling it?*

Yes. Pass `--verbose`, or its short form `-v`, and the terminal view opens with detail already shown:

```bash
ant beta:sessions connect sesn_011CZkZAtmR3yMPDzynEDxu7 --verbose
```

Detail here means tool inputs and results, token usage, and status events for the Claude Managed Agents session. Ctrl+O is the key that shows or hides it, so you can collapse the extra lines when they get noisy, or reveal them in a view you launched without the flag. The `connect` command needs `ant` CLI 1.32.0 or later.